Pointing an existing membership at a different RBAC Group, or at a different User, is not an in-place update in the Anthropic Terraform provider, which is in public beta. Either edit destroys the resource and re-creates it. The two arguments that carry this rule are `rbac_group_id` (the ID of the RBAC Group) and `user_id` (the ID of the User), the required arguments of `anthropic_rbac_group_member`.